Configuring an AWS OIDC identity provider for the Claude Office add-in means matching the issuer of the token it will receive. For Bedrock or WIF (workload identity federation) setups, the `.com` issuer is the wrong choice when the idToken is `.us`-issued. According to the claude-for-msft-365-install plugin's manifest guidance, the value that the provider must be given in that case is the following:

```
https://login.microsoftonline.us/{tenant}/v2.0
```